**Q: I inherited admin duties on our Claude Platform org. The Programs page shows "Configure" beside Enterprise Frontier Safeguards. Do I still have terms to sign?**

No. A **Configure** button next to **Enterprise Frontier Safeguards** (EFS, in beta) on the Claude Console Programs page, platform.claude.com/settings/programs, is the sign that your organization has access. Access can come from an Organization Admin accepting the terms, or your Anthropic account team may have granted it directly, and in that case the acceptance step is skipped.

Having access is different from having EFS running, since getting access turns EFS on for no workspace. The remaining setup is adding your cloud resources (your own bucket, and optionally your own encryption key) and then turning EFS on for each workspace that should use it.